Next sprint, a board-game publisher will switch its rules assistant to a different Claude model, reword the system prompt, and add photo uploads. The assistant answers only from official rulebooks. Someone recalls poking at it before release, but nothing was written down, and the ticket for the upgrade has no step for trying again.

A non-promptable offering on Claude Platform depends on limits that the product enforces, and testing is one of the guardrails that keep those limits working. The team should try to break the limit before launch, and again when the model, the prompt, or a feature changes. It should also keep a record of the results.

This sprint touches all three triggers, so the ticket needs a round of attempts to pull the assistant away from the rulebooks, with the outcomes recorded.